**put in prompt** is a button on the live progress pane of the Code Modernization plugin, an early-access display drawn beside the transcript in Claude Code. Pressing it copies the step shown under **Next** into the prompt box and does nothing further. The command stays unrun until a person presses Enter, because the pane never runs a command by itself.